Tomasz, a partner in a boutique regulatory firm, wants to spend the afternoon on work for the practice as a whole, with no single client's file selected. His engagements are still open, so he does not want to close any of them. The regulatory-legal plugin in Anthropic's claude-for-legal repository covers this in its matter-workspace skill, which tracks one active "matter", meaning one client engagement, at a time. He runs:

```
/regulatory-legal:matter-workspace none
```

The skill directs Claude to set `Active matter:` in the practice-level CLAUDE.md, the plugin's practice profile, to `none — practice-level context only`, and to confirm with the user. That line is the single record of which matter is active, so changing it detaches Tomasz from any matter and leaves him working at practice level only.